**Starting from a structure instead of a blank prompt**

Marcus moved from customer support into a product role at a logistics company. He now writes feature specs, plans the roadmap, makes sense of user research and briefs stakeholders, and he rebuilds his instructions to Claude from scratch every time.

The Product Management plugin for Claude Cowork covers that range of work. It helps write feature specs, plan roadmaps, synthesize user research faster, keep stakeholders updated and stay ahead of the competitive landscape. For research in particular, it ships with `/synthesize-research` and other discovery skills that are already structured to cluster raw signal into themes and rank them. Marcus adds the plugin and uses `/synthesize-research` as a starting point he can customize later. If his admin manages plugins and this one isn't available yet, a plain synthesis prompt in Cowork works without it.